**Q: So I'm building a little admin tool for our Claude Enterprise org, and I want to show a friendly message when a role lookup comes back "not found." What exactly should my code match on?**

Match on `rbac_role_not_found`. It is the one endpoint-specific code that the Claude API's Get RBAC Role endpoint (`GET /v1/organizations/rbac_roles/{rbac_role_id}`) returns with HTTP status 404, and it appears as the value of `error.details.error_code` in the response body.

Checking that field is more precise than checking the status, because the endpoint can also return the Claude API's general HTTP errors. Its other two specific codes, `organization_type_not_supported` and `parent_organization_required`, use status 400. Your Claude Enterprise organization meets the requirement here, as the RBAC Roles API is limited to Claude Enterprise organizations.